A researcher named Ingrid opens the model picker in Claude Code and notices the list is shorter than she remembers. An older model she once used is gone. Her lab mate's list still shows a retired model, and she wonders whether her account lost access to something.

The difference fits a change in Claude Code 2.1.336 (December 3, 2026). That release changed `/model` to leave out retired models, with one exception: the model currently in use stays in the list even if it is retired.

So a retired model that Ingrid is not using does not appear when she runs:

```
/model
```

Her lab mate can still see his retired model because it is the one his session is using. Other retired models are left out of his list as well.